# Partial tool calls on a Claude stream: what survives a schema failure

Strict tool use on the Claude API (`strict: true` on a tool) constrains the input of each call to the tool's JSON schema. Enforcement occasionally fails, and models later than Claude 5.5 can then stop with `schema_enforcement_failed`. Consider a turn that would have held three calls: `find_customer`, `create_ticket` and `send_summary`, where `create_ticket` is strict and its input doesn't match.

**The response.** The mismatched `create_ticket` call is left out, and `send_summary` goes with it because it comes later. The earlier `find_customer` call can stay. Unless a platform or feature such as Amazon Bedrock or message threads changes the result, the status code is 200 and `stop_details` is `null`, so neither one flags the incomplete list.

**The stream.** A streaming client may already have begun receiving `create_ticket`, and that block can stay open. The stop reason arrives in the `message_delta` event. In the Python and TypeScript SDKs, a stream helper's final message can end with a `tool_use` block whose `input` is incomplete, so the presence of a block doesn't show that the call is whole.

**The application's duty.** The entire response is discarded. The application doesn't execute `find_customer`, even though that call survived, and it doesn't append the turn to the conversation history. A strict tool's input is safe to use only when the stop reason is `tool_use`.

**The tool runner.** The tool runner helper in the Python and TypeScript SDKs follows the same rule with some exceptions: it doesn't run the calls that stay. When the request also has an output format, the runner can raise the error that `client.messages.parse()` raises, which is `pydantic.ValidationError` in Python and `AnthropicError` in TypeScript.